AirOps built a governed environment on top of the Claude Agent SDK. It controls what an agent knows, how it plans, what it can act on via MCP, which brand and quality rules it follows, and how it coordinates with other agents and humans. CEO Alex Halliday explained why this layer matters: "Prompts are portable. Any team can copy a good prompt. The harness that governs how agents operate, the brand context they draw from, and the decision history they accumulate? That provides compounding value to customers."